# How to limit Claude Code users to approved plugin marketplaces

By default, anyone using Claude Code can add any plugin marketplace, because `strictKnownMarketplaces` is unset. These steps replace that default with an allowlist.

1. **Work in managed settings.** `strictKnownMarketplaces` has managed scope only, so it belongs in the settings your organization deploys, such as `managed-settings.json`.

2. **List each approved source as an object.** The value is an array of marketplace source objects. The following permits two GitHub repositories, the second pinned to the `v2.0` ref, and one hosted `marketplace.json` URL:

```json
{
  "strictKnownMarketplaces": [
    { "source": "github", "repo": "acme-corp/approved-plugins" },
    { "source": "github", "repo": "acme-corp/security-tools", "ref": "v2.0" },
    { "source": "url", "url": "https://plugins.example.com/marketplace.json" }
  ]
}
```

3. **Expect checks beyond the first add.** Claude Code enforces the allowlist when a user adds a marketplace, and again on plugin install, update, refresh, and auto-update.

4. **Register the marketplaces separately.** The key is a policy gate: it decides what users may add and registers nothing on their machines. To restrict and pre-register in a single file, set `extraKnownMarketplaces` alongside it.

5. **Treat the empty array with care.** `"strictKnownMarketplaces": []` is different from leaving the key out. It is a complete lockdown that blocks every marketplace source, the official Anthropic marketplace included.

Some settings files spell the key `allowedMarketplaces`. That name is an alias for `strictKnownMarketplaces`, and whether it is accepted depends on the Claude Code version.